**Keeping the Code tab's Browser pane on localhost**

Admins of third-party (3P) Claude Desktop deployments got a way to stop the Browser pane in the Code tab from going beyond localhost in the release of 2026-07-16, v1.22209.0. The restriction applied to Claude and to the person using the app alike, while file previews and local dev servers kept working as before. It was switched on in Claude Code's `managed-settings.json` by giving the value `true` to the key `disableBrowserExternalNavigation`.